How does a stateless bridge know which Slack thread to answer when Anthropic's idle webhook gives it just a session ID? The address travels with the session. In the Slack × Claude Managed Agents quickstart from Anthropic's claude-quickstarts repository, the keys `slack_channel`, `slack_thread_ts` and `slack_team` are written onto the session when it is started. On idle, the handler retrieves the session, reads them back and replies in that thread with `chat.postMessage`. The field that holds these keys, and all of the bridge's routing state, is the session's `metadata`.